**Reading printed output, errors and file IDs from code execution**

When an application needs what the code execution tool printed during a Claude Messages API call, it reads the `stdout` string. Error text is in `stderr`, and the numeric status is in `return_code`. File identifiers are collected by walking the `content` array, where each `code_execution_output` entry supplies one `file_id`. These four fields make up the block typed `code_execution_result`, which the response nests inside a `code_execution_tool_result` content block.